**Hi! One of our members wants Claude to send email and update her calendar, but she only seems to have search options for Microsoft 365. What did I miss?**

She's missing the write tools, the part of Claude's Microsoft 365 connector that sends, creates and updates content. Start by confirming that a Microsoft Entra administrator has consented to the updated permission set that includes write scopes. Next, confirm that write tools are enabled in the Microsoft 365 connector configuration, or that she's covered by a role-based access policy that grants them. With both in place, have her disconnect and reconnect Microsoft 365 in **Customize > Connectors**.